"the evolution of agentic surfaces" and "Claude Managed Agents: get to production 10x faster" are two Claude blog posts whose customer stories the launch-your-agent example bank cites as proof that Claude Managed Agents runs in production. According to the example bank, the stories share a common thread, which is also its pitch to founders: the agent operates inside systems the company already uses (codebase, wiki, ticketing, chat), and the managed harness removes the infrastructure build entirely.